Port 8410 on all interfaces, written `:8410`, is the default address of the listener that a self-hosted Claude Managed Agents server dedicates to the egress gateway. It is the server's second listener, and the gateway is the only thing it serves. To give it another address, enable the gateway with `egress.gateway_enabled: true` and set `egress.gateway_listen`, whose environment variable is `CMA_EGRESS__GATEWAY_LISTEN`.